In a tool that collects utility bills, you've been adding sentences like "the PDF finished saving" to each result by hand. The browser use tool (`browser_toolset_20260801`) makes that unnecessary once you report download entries in the `state_changes` of a `browser_state` block.

The API renders each entry as one line of text for Claude, in the order the entries appear:

```text
Download completed with download_id: dl-1, URL: "https://example.com/pricing/price-list.csv". Saved to "/home/user/downloads/price-list.csv". Size: 48213 bytes.
```

These lines come after your result's text, separated by a blank line, and before any `Tab Context` footer, the API's summary of open tabs. Every kind of member result carries them, including `zoom` and tab-management results. A result with no `text` block, such as an image-only `screenshot`, gets the lines as their own text block, and the footer follows.